Every failed call to Claude in a veterinary clinic's .NET note-drafting tool lands in one `catch (Exception)` block, so staff see "something went wrong" whether the clinic's network dropped or the request was rejected. The developer wants two different messages.

The Anthropic C# SDK already separates these cases by exception type. When the Claude API answers with an error response, the SDK throws `AnthropicApiException`. When it can't connect to the API, it throws `AnthropicIOException`. Both types, along with the SDK's other exceptions, extend `AnthropicException`, which makes that base class a good final catch for any other SDK failure. Here `parameters` is a `MessageCreateParams`:

```csharp
try
{
    var message = await client.Messages.Create(parameters);
    Console.WriteLine(message);
}
catch (AnthropicApiException)
{
    Console.WriteLine("The API returned an error.");
}
catch (AnthropicIOException)
{
    Console.WriteLine("Could not reach the API.");
}
catch (AnthropicException)
{
    Console.WriteLine("Another SDK error occurred.");
}
```